Streaming thinking summaries is a Claude API feature that shows a summary of Claude's thinking as it arrives and then shows the answer. Thinking is the reasoning that Claude can do on a problem before it responds. With this feature, an application streams the response and displays the summarized reasoning first, so the people who use it can see how Claude reached its answer.